**Building an internal review queue for Claude Enterprise members who want a bigger limit. What calls do I wire up?**

Four endpoints of the Spend Limits API cover the queue:

```
GET  /v1/organizations/spend_limit_increase_requests
GET  /v1/organizations/spend_limit_increase_requests/{id}
POST /v1/organizations/spend_limit_increase_requests/{id}/approve
POST /v1/organizations/spend_limit_increase_requests/{id}/deny
```

The first lists members' requests for a higher spend limit, along with the context an admin needs to decide. The second fetches one request by its ID, which suits a detail view. The last two back your approve and deny buttons, one request per call. Reading takes the `read:spend_limits` scope on the Enterprise Admin API key, while approving and denying take `write:spend_limits`. The API works for Claude Enterprise organizations only.